Ana Hoang works at an agency that looks after websites for several clients, each tracked as its own project in Sentry. A bakery client calls to say online orders seem broken. Ana wants the latest problems from that one project, without the other clients' errors mixed in.

In Claude Code, the Sentry plugin provides the `/getIssues` command, which retrieves recent issues from a specific project. Its form is:

```
/getIssues [projectName]
```

Ana puts the name of the bakery's project in place of `[projectName]` and runs the command. This differs from the plugin's `/seer` command, which is followed by a natural language query. With `/getIssues`, the input is a project name and the result is that project's recent issues.